Customers often paste links into their messages to a software company's support agent, which runs on Claude Managed Agents. The support operations lead wants to know whether the agent is permitted to fetch those pasted links.

A teammate reads the agent with `anthropic_beta_agent`, a data source in the public beta Anthropic Terraform provider:

```hcl
data "anthropic_beta_agent" "support" {
  agent_id = var.agent_id
}
```

The relevant attribute is `user_input`, at `tools.agent_toolset_20260401.configs.web_fetch.url_sources.user_input`. It belongs to `url_sources`, the object that says which sources contribute URLs that the `web_fetch` tool may fetch. `user_input` says whether URLs in the text of user messages may be fetched. It is null when not set, and null allows them. The attribute is read-only, so the data source reports the agent's setting without changing it.